Reviewing requests for a higher spend limit through the Claude platform's organization API can be done for the whole set or for one request. The whole set comes back with the newest requests at the top, from List Spend Limit Increase Requests:

```
GET /v1/organizations/spend_limit_increase_requests
```

A single request is fetched by appending its ID to that path, which is the Get Spend Limit Increase Request endpoint:

```
GET /v1/organizations/spend_limit_increase_requests/{spend_limit_increase_request_id}
```